The admin panel of a hotel concierge bot has a Stop button for memory rebuilds. Impatient staff double-click it, and some press it after the job has already ended, so the developer needs to know which presses are harmless.

Behind the button is a dream, a Claude Managed Agents job in research preview that reorganizes a memory store from past sessions. In Python, stopping it takes one call:

```python
client.beta.dreams.cancel(dream.id)
```

The outcome depends on the current status. A `pending` or `running` dream becomes `canceled` immediately. A second click on a dream that is already `canceled` does nothing and is safe, since the call is idempotent there. A dream that has reached `completed` or `failed` can't be canceled, and the request returns 400. The panel should handle that 400, or hide the button for those two states.